The Claude Console Admin API key, prefixed `sk-ant-admin01-...`, has a conditional reach on the Claude Compliance API. It can call `GET /v1/compliance/activities`, the Activity Feed, provided it was created while the Compliance API was enabled for the organization. A key created while the API was not enabled does not carry `read:compliance_activities`. Organization metadata is out of reach: a key made on the Admin keys page in the Claude Console cannot hold `read:compliance_org_data`, so it cannot read that data.